Inconsistent performance and a large amount of time spent on prompt engineering and testing were, by Anthropic's account, common results when developers wrote complex prompts telling Claude to include source information in its answers. The underlying need was a way to verify which sources stood behind an AI-generated response. Anthropic's answer to that need was Citations, the API feature it announced on June 23, 2025.